`description` is a YAML frontmatter field of a Claude Code slash command, set between the `---` lines at the top of the command's Markdown file. It takes a string, and its value is the brief description shown in `/help`. If the field is omitted, the first line of the command prompt is used. The command-development skill in Anthropic's plugin-dev plugin recommends a clear, actionable description under 60 characters.

```yaml
---
description: Review pull request for code quality
---
```